Claude's Pricing page holds the complete price list for the models on Claude Platform. Batch discounts are included there, and so are prompt caching rates. A model's own figures, such as $1 per million input tokens and $5 per million output tokens for Claude Haiku 4.5, cover that model only, while the Pricing page at https://platform.claude.com/docs/en/about-claude/pricing gives the full list.